# Worked example: paging through a memory store on Claude Platform on AWS

Suppose a memory store holds 250 memories, the text documents kept at paths in the store, and you want all of them listed through the beta List Memories endpoint on Claude Platform on AWS.

**Pick the page size.** The `limit` query parameter ranges from 1 to 100 and defaults to 20. Using 100 needs three pages instead of thirteen. That works only without `view=full`, which returns document content and caps each page at 20 items.

**Request the first page.** Leave out the `page` parameter. The AWS call uses a regional host, SigV4 signing through curl, a session token and a workspace header:

```bash
curl "https://aws-external-anthropic.$AWS_REGION.api.aws/v1/memory_stores/$MEMORY_STORE_ID/memories?limit=100" \
    -H 'anthropic-version: 2026-10-21' \
    -H 'anthropic-beta: agent-memory-2026-07-22' \
    --aws-sigv4 "aws:amz:$AWS_REGION:aws-external-anthropic" \
    --user "$AWS_ACCESS_KEY_ID:$AWS_SECRET_ACCESS_KEY" \
    -H "x-amz-security-token: $AWS_SESSION_TOKEN" \
    -H "anthropic-workspace-id: $ANTHROPIC_AWS_WORKSPACE_ID"
```

**Read the response.** The `data` array is one page. Its order is stable and set by the server, so sort on your side if you need a particular order. This request sets no `depth`, so every item is a `memory` object. The other item type, the `memory_prefix` directory marker, appears when `depth` was set, and such markers would count toward `limit` too.

**Continue.** The response also carries `next_page`, a value such as `page_MjAyNS0wNS0xNFQwMDowMDowMFo=`. Repeat the same request with that value as the `page` query parameter.

**Stop.** Keep going until a response has `"next_page": null`, which means there are no more results.